**Deleting the `enabled` line from a Claude Tag channel block**

*Someone tidying their HCL asks:* If I remove `enabled` from my Claude Tag channel's `settings`, the channel just keeps its last value, right?

*Answer:* It doesn't. In Anthropic's Terraform provider, each Claude Tag resource is the full description of one Slack channel's or workspace's settings. Anything you omit gets cleared, and an inherited value applies in its place. For a channel, that can be the value set on its workspace, so the workspace setting may end up deciding whether Claude is on there.

There is a single exception: leaving out a channel's reply mode doesn't clear it. These resources use the Claude Tag API, a beta for Claude Enterprise organizations only.